**Reviewing a pull request that filters blocks out of assistant turns containing `fallback`. Should I reject it as history editing?**

Not if it filters the right blocks at the right time. The Claude API's Refusals and fallback page, under "Continuing the conversation", asks clients to omit certain blocks that come before the final `fallback` block in a turn: `thinking`, `redacted_thinking`, client-side `tool_use` and unpaired `server_tool_use`. That page has the full list.

The omission does not break the preserved-thinking prefix check, which verifies that the conversation before a replayed thinking block is unchanged. Confirm three details in review: the filter applies from the first time the turn is sent back, it targets blocks before the final `fallback` block, and it leaves the `fallback` block where it appeared.